# When the plugin marketplace setting in Claude Desktop stopped being Beta

An administrator checking whether the Claude Desktop setting for allowed plugin marketplaces still counts as a Beta feature can date the change to 2026-08-27. The release from that day, v1.40609.0, listed the dropped Beta marking among its managed configuration changes. The key that lost the label is `allowedPluginMarketplaces`.